# Practice problems: will the kept thinking stay valid?

Each problem uses compaction on the Claude API (beta, header `compact-2026-09-04`) in a conversation with `claude-fable-5-2`, a model with preserved thinking. Kept turns are those that follow the compaction block. Assume that every condition not mentioned is met.

**1.** Compaction A ran on a model without preserved thinking. Afterward, Claude produced thinking block T. Compaction B ran on `claude-fable-5-2` and kept T's turn.

*Valid.* A predates T, so it doesn't count. T is bound to A's block and survives later compactions that meet the conditions.

**2.** T existed before both compactions and was kept through each. A ran without preserved thinking, and B ran with it.

*Invalid.* Surviving two compactions requires that both ran on a model with preserved thinking.

**3.** Request B contains A's block and six messages, and it omits the last four. What does the new block cover?

*The old summary and those six messages.* The four omitted messages become kept turns of the new block.

**4.** The last summarized message and the first kept message both have the role `user`.

*Invalid.* The API merges the kept message into the summarized one. A mid-conversation `role: "system"` message in first position is merged as well. Compacting exactly the `messages` of a request already sent avoids this, because Claude's reply then comes first.

**5.** The compaction request uses a reworded `system` prompt.

*The condition is broken.* `system` and `tools` must match the requests that produced the thinking, and must stay the same on following requests.

**6.** The only difference in `tools` is a tool marked `defer_loading: true` that nothing has referenced.

*Valid.* That tool is the exception to the matching rule.